**Q: We push Claude Desktop settings through MDM. What's the config equivalent of letting the app register itself with an MCP server's OAuth provider?**

On the server's `managedMcpServers` entry, in an MDM or bootstrap configuration, set:

```json
"oauth": true
```

Claude Desktop then uses dynamic client registration to create its own public client, and it lists one redirect URI for that client, normally `http://127.0.0.1:53280/callback`.

Some entries get this behavior without the key. An `http` or `sse` entry is handled as if it had `"oauth": true` when its server asks for authentication, provided that the entry has no `oauth` key, no `headersHelper`, and no `Authorization` header.